**I assumed the Make plugin for Claude could manage data stores as a whole but couldn't touch the records in them. Am I wrong about that?**

You are, because the Make plugin for Claude lists tools at both levels. Five of them act on the data stores themselves:

```
data-stores_list
data-stores_get
data-stores_create
data-stores_update
data-stores_delete
```

Five more act on the records inside a data store:

```
data-store-records_list
data-store-records_create
data-store-records_update
data-store-records_replace
data-store-records_delete
```

The two sets differ in one place. Data stores have a get tool, `data-stores_get`, with no counterpart among the record tools, and records have a replace tool, `data-store-records_replace`, with no counterpart among the data store tools.